Use `az ad sp create` to add Anthropic's service principal to your Entra tenant for Claude's customer-managed encryption keys (CMEK) with Azure Key Vault, then copy the `id` field from the output:

```bash
az ad sp create --id 8635ae1a-3e5d-44e8-a4ed-e0f614466f87
```

Should it exit with an "already exists" error, this returns the `id` instead:

```bash
az ad sp show --id 8635ae1a-3e5d-44e8-a4ed-e0f614466f87 --query id -o tsv
```

To confirm in the Azure portal, go to **Microsoft Entra ID > Enterprise applications**, clear the default application-type filter, and search for `anthropic-cmek-client-us`.